**A code execution call that arrives without a result**

A Claude API response can show a call to the code execution tool with no matching result block. This is the expected behavior when the model has called one of your client tools, which your application runs itself, alongside code execution. The sandbox output comes in a later response. To receive it, run your client tools and send their outputs back to the API as `tool_result` blocks.